**Troubleshooting the tool runner: availability and Python definitions**

The tool runner is the beta SDK helper that executes tools automatically when Claude calls them. These checks cover setup questions.

*Is my model supported?* Compare the model ID with this list, grouped by family.

- Fable: `claude-fable-5-2`, `claude-fable-5-1`, `claude-fable-5`
- Mythos: `claude-mythos-5-2`, `claude-mythos-5-1`, `claude-mythos-5`, `claude-mythos-preview`
- Opus: `claude-opus-5-6`, `claude-opus-5-5`, `claude-opus-5`, `claude-opus-4-8`, `claude-opus-4-7`, `claude-opus-4-6`, `claude-opus-4-5-20251101`
- Sonnet: `claude-sonnet-5-6`, `claude-sonnet-5-5`, `claude-sonnet-5`, `claude-sonnet-4-6`
- Haiku: `claude-haiku-5-5`, `claude-haiku-4-5-20251001`

*Is my platform covered?* The tool runner is offered as a beta on Microsoft Foundry, on both the Anthropic managed and Google managed forms of Claude Models on Google Cloud, on Claude Platform on AWS, on Amazon Bedrock including bedrock-runtime, and on the Claude API itself.

*I moved my Python code to the async client. What changes in my tools?* Swap `@beta_tool` for `@beta_async_tool`, and write the function with `async def`.

*Where does my Python tool's schema come from?* The `@beta_tool` decorator in the Anthropic Python SDK builds the JSON schema by inspecting the function's arguments and docstring. If the schema looks thin, review the type hints and the docstring, including the `Args:` descriptions.

```python
from anthropic import beta_tool


@beta_tool
def calculate_sum(a: int, b: int) -> str:
    """Add two numbers together.

    Args:
        a: First number
        b: Second number
    """
    return str(a + b)
```